**I look after our docs, and I heard the Swagger plugin in the Claude marketplace has tools for tables of contents and for individual documents too. Is that right?**

That's right. Swagger's listing in the Claude marketplace shows three table-of-contents tools: `create_table_of_contents`, `list_table_of_contents` and `delete_table_of_contents`. It also shows two document tools, `get_document` and `update_document`. Going by the names, a table of contents can be created, listed and deleted, while a document can be retrieved and updated. These five sit among the tools of a listing that describes working with your APIs and documentation through natural conversation, including creating, managing and publishing documentation portals.